Talking to one's own profile from inside Claude is among the things the SuperMe connector allows. A user who wants to hear from one particular person can instead ask that individual's SuperMe profile, and a user who is looking for people or groups can search both profiles and work groups. All of these options appear on SuperMe's listing in the Claude marketplace.